**`/legal-response` and deadlines**

The `/legal-response` skill in Anthropic's Legal Productivity Plugin gives Claude two instructions about timing. The general one is to track response deadlines and offer to set calendar reminders. The stricter one concerns regulated responses, with data subject requests (DSRs) and subpoenas named as the examples: for these, Claude is to always note the applicable deadline and the regulatory requirements. A DSR is a request for data access, deletion or correction.